"The context layer that makes AI agents enterprise-ready" is the phrase that one Claude marketplace listing uses for its product. The need behind the phrase is that AI agents working with an organization's data require enterprise context to do so. According to the listing, that context is supplied by the MCP server from DataHub, which is offered as a plugin for Claude.